**Making a service account a workspace admin from the shell**

To promote a service account with an explicit workspace membership to admin of that workspace, set `WORKSPACE_ID` and `SERVICE_ACCOUNT_ID` to the two IDs, then run this request against the Claude API:

```bash
curl https://api.anthropic.com/v1/organizations/workspaces/$WORKSPACE_ID/service_accounts/$SERVICE_ACCOUNT_ID \
  -H 'Content-Type: application/json' \
  -H 'anthropic-version: 2026-10-21' \
  -H "Authorization: Bearer $ANTHROPIC_API_KEY" \
  -d '{"workspace_role": "workspace_admin"}'
```

The credential is sent as a Bearer token. Fill `ANTHROPIC_API_KEY` with an `org:admin` OAuth access token, obtained from `ant auth login --scope org:admin` or a workload identity federation rule; an Admin API key will not work. The endpoint being called is Update Service Account Workspace Member.